Under the `stakeholder-summary` skill of Anthropic's commercial-legal plugin (claude-for-legal repository), the escalation reconciliation can move but cannot disappear. The reconciliation shows whether the approvers named in a contract review have all been routed. If the stakeholder-facing summary needs to stay narrow, it can live in a "routing status" footer or an attached note, but it has to exist. The skill gives its reason in one sentence: "A summary that implies routing is complete when it is not is worse than no summary."